Among the AWS routes to Claude, Claude Platform on AWS alone lists Managed Agents for classifier refusals, and it does so with the status Beta. Classifier refusals are what a request gets when a safety check declines it. Amazon Bedrock and Amazon Bedrock (bedrock-runtime) list only the Messages API. The same is true outside AWS for Claude Models on Google Cloud and for Microsoft Foundry under both hostings.